Seventeen models can give strategic guidance to Claude Haiku 4.5 while it is generating. They are Claude Mythos 5.2, 5.1 and 5; Claude Fable 5.2, 5.1 and 5; Claude Opus 5.6, 5.5, 5, 4.8, 4.7 and 4.6; Claude Sonnet 5.6, 5.5, 5 and 4.6; and Claude Haiku 5.5. In such a pair, Claude Haiku 4.5 is the executor that carries out the task, and the consulted model is the advisor. The Claude Platform feature that connects them is the advisor tool, which is in beta.